Priya maintains a payments library, and her test suite has a dozen failures after a dependency upgrade. Each time Claude Code fixes a few and ends its turn, she types "keep going" and waits again. She would like to state the finish line once.

The `/goal` command in Claude Code does that. Its form is `/goal [condition|clear]`, and once a condition is set, Claude keeps working across turns until the condition is met or the goal clears for another reason. Priya starts her message with the command, since a command is only recognized at the start of a message:

```
/goal all tests in the suite pass
```

Later she comes back from a meeting and has forgotten her exact wording. Typing `/goal` with no argument shows the current goal, or the most recently met goal.